**Q: If I ask Claude in Outlook to set up a meeting, will the invite go out to everyone automatically? I'd like to look at it first.**

You get to look first. Suppose you give Claude in Outlook a scheduling request like this one:

```text
Find 30 minutes with the team before Thursday.
```

Claude drafts the invite with the attendees filled in, then waits for you to click Send. Inside Claude for Microsoft 365, this step can close out a conversation that moved through several apps, for example one that began with an emailed brief, continued through a Word memo, an Excel model and a PowerPoint deck, and returned to Outlook to book time with the team.